**A teammate insists that leaving out `tool_choice` always means "none", so our tools are ignored unless we set it. True?**

Your teammate is right about only one case. The Claude Messages API has no single default for `tool_choice`, the parameter that controls whether Claude calls tools. The default follows from what the request contains:

| Request | Default `tool_choice` | Effect |
| --- | --- | --- |
| Provides tools | `auto` | Claude determines whether to call a tool |
| Provides no tools | `none` | Claude can't call tools |

A request with definitions in `tools` and no `tool_choice` therefore lets Claude call them, though it may also reply directly. To send tool definitions while preventing calls, set the option to `none` yourself. The parameter is spelled `toolChoice` in the Java and PHP SDKs and `ToolChoice` in the C# and Go SDKs.